**Two Logins, One Identity: Questions About Credentials for Claude Models on Google Cloud (Google managed)**

*Which credentials does the Anthropic SDK pick up?*
The SDK client for Claude Models on Google Cloud (Google managed) relies on Application Default Credentials, which are Google Cloud credentials for the identity making the calls. If they aren't in place yet, this command may be needed to create them:

```bash
gcloud auth application-default login
```

*I plan to use cURL instead. Is the setup the same?*
No. A cURL caller can obtain a token with `gcloud auth print-access-token`, and that command draws on the login that belongs to the gcloud CLI itself. Establish that login beforehand with either `gcloud auth login` or `gcloud init`:

```bash
gcloud auth login
gcloud auth print-access-token
```

*Why do the two commands look so alike?*
Both begin with `gcloud auth`, but they serve different callers. The form containing `application-default` prepares what the SDK client uses. The plain `gcloud auth login` signs in the CLI, which is what `print-access-token` depends on.

*Do I have to install gcloud?*
The gcloud CLI is a requirement for local development. You also need a Google Cloud project that is able to use Agent Platform, the part of Google Cloud through which Google operates this offering.

*Once I'm signed in, can I call Claude?*
Signing in supplies credentials, and permission is a separate requirement. The calling identity must hold an IAM role that contains `aiplatform.endpoints.predict`. Agent Platform User, whose role ID is `roles/aiplatform.user`, is one role that includes it. The condition is the permission itself, so that role is an example of a suitable choice, and the requirement applies whether the request comes from the SDK or from cURL.